A language-tutoring app has asked the Claude API to summarize the first forty messages of a lesson while the student kept chatting. The summary is back, and the developer must work out how to splice it in without losing the newer exchanges.

This is on-demand compaction (beta `compact-2026-09-04`), which returns one signed `compaction` block. The first request after the block arrives adopts it. Remove from the front of the history exactly the messages that went to the compaction request, and place the block first as its own `assistant` message. The API also accepts it as the first content block of the first kept message. Messages appended since the compaction request all stay, thinking included, and their thinking keeps verifying.

```python
messages = [{"role": "assistant", "content": [compaction_block]}] + history[len(summarized):]
```

In this Python line, `summarized` is the list sent for compaction. Send the beta header on this request too.